A freelance developer has been hired to replace a client's overnight stock job with something that runs without a dedicated server. She has Claude Code, an agentic coding tool, open in the project and is unsure how to phrase the request.

Anthropic's Code Modernization Playbook supplies an example prompt for platform modernization, taken from its retail sample scenario:

```
Convert the batch job in /inventory/daily_reconciliation to a serverless function written in Python3.
```

The sentence states three things: where the existing batch job lives (`/inventory/daily_reconciliation`), the target form (a serverless function) and the language (Python3). In the scenario, an unnamed retail chain gave Claude Code this prompt while converting self-hosted infrastructure to AWS Lambda functions, and it transformed cron-based, scheduled automation into real-time updates. The freelancer can keep the wording and substitute her client's path.